Event plaintext is readable through the beta Access Transparency transparency log, which explains why all of its endpoints demand the Activity Feed's scope. The plaintext is each event's canonical bytes, delivered in an `application/octet-stream` body. To parse it, read a big-endian `uint16` length, read that many bytes as one leaf entry, and repeat. Addresses, partial forms, cache behavior and errors match hash tiles. This format is the entry bundle, served by the Compliance API at `GET /v1/compliance/transparency_log/tile/entries/{index}`.